Negotiated discounts on Claude Platform on AWS and Claude in Microsoft Foundry apply at the token-to-CCU conversion. A CCU, or Claude Consumption Unit, is the unit in which these platforms invoice through their marketplaces. A discount shows up as fewer CCUs metered for the same token usage, while the price of each CCU stays fixed at $0.01 USD.